**One moving breakpoint versus several fixed ones in Claude API prompt caching**

A cache breakpoint marks the end of a prompt prefix that the Claude API stores for reuse. An explicit breakpoint is a `cache_control` marker that stays on whichever content block the developer chose. The automatic breakpoint, switched on by a `cache_control` field at the top level of the request, is positioned by the system.

Its position follows a simple rule. The system selects the last cacheable block, so the breakpoint travels forward each time the conversation gets longer. When the final block is not an eligible target, the system walks backward to the nearest eligible block without reporting that it did so. When no block qualifies, automatic caching is skipped.

This movement matches what a multi-turn conversation needs, namely a breakpoint on the newest turn. Automatic caching is therefore the default for such conversations, and the application keeps no record of markers.

Five situations call for explicit breakpoints instead:

1. The prompt ends in content that is unique to each request.
2. Parts of the prompt change at different rates. Automatic caching supplies exactly one breakpoint, which cannot mark several stability boundaries, such as fixed tools, context refreshed daily and a conversation that changes every turn.
3. Different blocks need different lifetimes. The automatic breakpoint has one TTL: 5 minutes by default, or 1 hour with `ttl: "1h"` on the top-level field.
4. One turn appends more than 20 positions. The cache lookback covers 20 blocks, so it can miss the previous entry. A consecutive run of `tool_use` blocks collapses to one position, and a run of `tool_result` blocks does too.
5. The model or platform does not offer automatic caching.